A small proxy sits in front of a museum's collection-cataloguing agent. Its only job is to lift curators' team names out of a nested part of the login data before requests reach the self-hosted Claude Managed Agents server. The developer would like to retire it.

The server can read nested claims itself. In an `auth.issuers` entry (an OpenID Connect issuer whose tokens the server accepts), `groups_claim` names the claim that lists the caller's groups, and it defaults to `groups`. `subject_claim` names the claim that identifies the caller, with `sub` as the default. In both fields, a name that starts with `/` is a JSON Pointer into nested claims.

```yaml
auth:
  issuers:
    - name: museum-staff
      issuer_url: https://login.example.com
      audiences: [cataloguing]
      groups_claim: /org/teams
      roles:
        - group: curators
          role: user
```

Here the groups come from `teams` inside the token's `org` claim, and callers are still identified by `sub`.